After Carlos blocked pod connections to the host on his self-run cluster, his agents stopped resolving names. His quick fix was to allow all traffic to the DNS address.

That fix is too wide. Nodes running Claude Managed Agents sandboxes carry two firewall DROP rules, one in mangle `PREROUTING` and one in `INPUT`. Two setups need `-j ACCEPT` rules ahead of each, because the node holds an address that sandboxes use. With NodeLocal DNSCache, accept the cache's address on port 53, for UDP and for TCP. With kube-proxy in IPVS mode, accept the cluster DNS Service's address on port 53, the `cma-dispatcher` Service's address on TCP port 8443, and an in-cluster server on its Service's address and port.

Every accept rule must name one address, one protocol and one port. Accepting an address on every port, as Carlos did, opens the kubelet too.